All that the owner of a ceramics studio can hand her developer is a spreadsheet export of products. There are no systems to connect to, yet she wants to try a shopping assistant on her real catalog.

The `/scaffold-commerce-agent` command of the commerce-builder plugin covers this with a fixture-backed backend, one that reads from a data export instead of live systems. The backend is written the way `MockRetail` and `MockRetailMerchant` are written in `anthropics/commerce-agents`. Where those mocks load `examples/demo_common/storefront_fixtures.py` or `merchant_fixtures.py`, the new backend loads the export instead.

Only the flows that the data supports are indexed. A product export holds no orders or policy content, so customer-care, which needs both, stays out of the index. The decision record in `CLAUDE.md` notes the backend as "fixture-backed".